**GitHub Pages and SharedArrayBuffer**

GitHub Pages doesn't support custom headers, so a site hosted there cannot send the headers that cross-origin isolation normally relies on. For SharedArrayBuffer, the shared-memory web API used by the Zoom Meeting SDK Web, the Zoom plugin's guide uses the Service Worker method instead. The developer downloads `coi-serviceworker.js` from gzuidhof/coi-serviceworker on GitHub, places it in the repository root, and adds this tag to the HTML before other scripts:

```html
<script src="coi-serviceworker.js"></script>
```